Consider a `get_weather` tool for the Claude API whose schema requires `location` and leaves `unit` optional. Two sample inputs show Claude both valid forms: San Francisco with a Fahrenheit unit, and New York with the location alone. Each sample is an object shaped like the tool's input, and they are collected in an array at the same level as `name`, `description` and `input_schema`. That array is called `input_examples`:

```json
"input_examples": [{"location": "San Francisco, CA", "unit": "fahrenheit"}, {"location": "New York, NY"}]
```